A music lesson scheduling service on Claude Platform is choosing between Amazon S3 and Google Cloud Storage for the bucket that receives Anthropic's encrypted files. The developer comparing them needs one more row: what causes a file to be deleted.

The files are Sealed Safety Data, which Enterprise Frontier Safeguards (EFS, in beta) requires in customer-owned storage, and the trigger depends on the bucket type. Google Cloud Storage goes by object age: the bucket's own lifecycle rules delete an object after it's 28 days old and permanently remove it at least a day later. Amazon S3 on Claude Platform goes by contents: Anthropic deletes an object once everything inside is past the retention period of up to 28 days after the request, and the customer configures no cleanup. With S3, old versions and some objects stay longer.